**Idle notice: what each session displays**

A Claude Code idle notice, the one-time report that another session on this machine has gone idle or exited, is visible on both sides. The watched session displays a line saying another process asked to be told when the session is next idle. The asking session displays the notice as a line that names the watched session, and that line can include the time the turn finished and a one-line status from the turn. When the asking session is idle, Claude Code starts a new turn with the notice. Both sessions need v2.1.236 or later.